**One timeline for Claude Enterprise and every other AI tool**

Incidents backed by an evidence chain, raised from a single timeline that holds Claude Enterprise activity beside all of an organization's other AI tools, are the output of the Kapalins integration. Every event on that timeline is tied to a user, and one shared policy engine and set of detection rules evaluates it. Kapalins gets the Claude events through the Claude Compliance API, which only the Primary Owner of a Claude Enterprise organization can enable.